**Troubleshooting: old directories under `/mnt/memory/` after a worker crash**

*Symptom.* A worker for a self-hosted Claude Managed Agents sandbox (beta) was killed mid-session. Memory files from that session are still on the sandbox's disk under `/mnt/memory/`.

*Cause.* The worker is the process you run that claims work items from your environment's work queue and serves sessions. Memory stores, along with their version history, are hosted by Anthropic. While a worker serves a session that has a store attached, it holds a working copy under `/mnt/memory/` and syncs changes back to the store. Deleting that copy happens when the worker finishes with the session. If the process exits before its teardown runs, the copy stays where it is.

*Who fixes it.* You do. Anthropic's part of the shared responsibility model covers what it runs: session and work queue integrity, multitenant isolation, and agent-context minimization. Your sandbox's filesystem is not on that list.

*Resolution.*

1. Remove the leftover copy, and add a cleanup step of your own for unclean exits.
2. Review the permissions on `/mnt/memory/`.
3. If several sessions share a filesystem, isolate them from each other so that a later session cannot read an earlier session's leftovers.

*Check at the same time.*

- **Credentials.** A work item can carry a per-session `secret` (`Secret` in C# and Go) that the worker uses in place of the environment service key. It belongs only in the sandbox serving that session. Confirm that it was not written to a shared volume, an image, or a log.
- **Session content.** Conversation text and tool outputs pass through the worker and remain in your environment, where Anthropic has no visibility into what happens to them. Apply your own policy to retain, redact, or delete whatever the crashed worker logged.